**Q: Got an `audio.pcm` from a Zoom Video SDK session on Windows. Quickest way to hear it?**

Play it with FFplay and state the format on the command line. For a mono file, the Zoom plugin's Raw Audio Capture example, in Anthropic's knowledge-work-plugins repository, shows this command:

```cmd
ffplay -f s16le -ar 32000 -ac 1 audio.pcm
```

The flag `-f s16le` means signed 16-bit little-endian PCM, `-ar 32000` sets the sample rate to 32000 Hz, and `-ac 1` means mono. Use `-ac 2` if the capture is stereo. The example warns against assuming 44100 Hz, because raw audio from the Zoom Video SDK for Windows is given as 32000 Hz.